When a Zoom app has to be authorized for an entire account, or for specific users in it, the fitting OAuth type is Admin, whose scopes take the form `*:admin`. When people authorize only themselves, as self-service, the type is User, which relies on user scopes. Both options belong to the General App, Zoom Marketplace's modular app type. The Zoom plugin for Claude states in its App Types reference that a General App chooses one of the two.